Thousands of property listings need translating for a real estate portal, and each request starts with the same lengthy glossary and tone guide. The developer wants that shared opening stored before the bulk of the work begins, so the later requests can read it back.

With the Message Batches API, the most cost-effective approach uses prompt caching's 1-hour cache, which keeps a prompt prefix reusable for longer than the default 5 minutes. The steps are:

1. Gather the message requests that share the glossary prefix.
2. Send a batch holding a single request with that prefix and a 1-hour cache block. This writes the prefix to the 1-hour cache.
3. Monitor that job to learn when it completes.
4. Submit the remaining listings as soon as it has completed.

Hits in batches remain best-effort, since requests can be processed concurrently and in any order.